**Q: I'm the engineer building our plugin publishing pipeline on Claude Enterprise. Who makes the key for the Plugins API, and where? I'd like to know whom to ask.**

Ask your organization's primary owner, who is the person that creates the Enterprise Admin API key. They do it in claude.ai on the API settings page: open **Organization settings**, then **API**. The direct address is `https://claude.ai/admin-settings/api-access`.

Tell the primary owner which scopes (permissions) the key should have. The Plugins API's `GET` endpoints accept `read:plugins`, and its `POST` and `DELETE` endpoints accept `write:plugins`. A pipeline that publishes plugins needs `write:plugins`, and one key can hold both scopes.